**Fields of `ccr_agent_proxy_provisioning_link_submitted`**

`ccr_agent_proxy_provisioning_link_submitted` is the Compliance API activity for a credential that a teammate submitted to a Claude Code agent proxy profile through an owner's one-time provisioning link. As returned by `GET /v1/compliance/activities`, it includes these fields:

- `credential_id`, `link_id` and `profile_id`, which identify the credential, the link and the profile the credential was created in.
- `credential_type`, the kind of credential, for example `"bearer"` or `"basic"`.
- `host_constraint`, an optional array of the host name patterns the credential may be sent to.